**What kinds of files can Claude cite from?**

*First time using the Claude API. I've got PDF brochures, some text notes, and content I've already cut into pieces. The brochures are heavy on photos. What works with citations?*

All three kinds of content have a matching format. The citations feature, which returns the passages supporting Claude's claims, accepts PDFs, plain text documents and custom content documents. Send the brochures as PDFs, the notes as plain text, and the pre-cut pieces as custom content, where the API keeps your content blocks as they are.

The photos are the limit. Citations cover text only, so Claude can't cite images, and that includes images embedded in a PDF. Only the text extracted from your brochures can be cited.